**Retrospective: an operator could not follow a Claude Fable 5.2 log-analysis agent**

*The setup.* An agent on Claude Fable 5.2 reads server logs through tool calls, which are requests from the model to run functions that the application provides. An operator watches the agent's messages in a side panel.

*The complaint.* The first thing in the panel was a tool call with no introduction. Few messages followed, and the operator had no account of what had been checked.

*Causes.* Two of the gaps are known Claude Fable 5.2 behaviors. It might make its first tool call without saying what it is about to do, and it sometimes writes few progress updates across a long run of calls. The missing account matches a broader default. Compared with previous models, Claude's latest models are less verbose and might skip detailed summaries for efficiency, moving from a tool call straight to the next action. They are also more direct and grounded, reporting facts in place of self-celebratory updates, and more conversational, with slightly more fluent and colloquial wording. Some models depart from these defaults.

*Prompt changes.*

```text
Before your first tool call, write one line saying what you are about to do.
Give regular progress updates as you work.
After completing a task that involves tool use, provide a quick summary of the work you've done.
```

*If the model changes.* The remedy differs by model. Claude Fable 5.1 calls for removing instructions that hold updates back and then requesting updates explicitly. Claude Opus 5 can run long in its user-facing responses and calls for an explicit conciseness instruction.